A Team plan gives Claude Tag (Claude working in Slack channels) name-based blocked channel patterns. It does not include the per-scope enable switches for individual workspaces and channels, which are an Enterprise-plan capability. Team plans also can't enable HIPAA. If protected health information (PHI) may be present in a Slack workspace and the organization is on a Team plan, Claude Tag should not be deployed in that workspace.